# Troubleshooting `execution_identity` for Managed Agents on Amazon Bedrock

In the Claude Managed Agents beta on Amazon Bedrock, an agent's `execution_identity` field holds an AWS IAM role in this form:

```json
{"type": "aws_role", "role_arn": "<role ARN>"}
```

**A session runs under a different role than the one on its agent.**
This is allowed. The agent's role is what a session can take when its create-session request is silent about roles. The field places no restriction on sessions, so check whether the create-session request named another role.

**The sandbox is not using the role set on the agent.**
`execution_identity` and the execution role of the session's sandbox are separate things. The role stored on the agent is not the sandbox's execution role, so this field is the wrong place to look for it.

**Create Agent returns a 400 error.**
Confirm that the body sent to `POST /anthropic/v1/agents` names a role. The field is required, and Amazon Bedrock rejects a request whose role is missing or empty. Check the caller as well: only a caller signed in as an IAM role can send a role, which makes that the only kind of caller able to create an agent.

**A client type marks the returned field as nullable.**
The returned agent object does declare `execution_identity` as optional or null. Null appears in a single case, an agent that was stored without any role, and no request is able to create such an agent. For an agent created through the API, expect an object with `type` set to `"aws_role"` and the role's ARN in `role_arn`.